**Q: I can't find a dedicated Google Cloud client class in the Java SDK. How does Java connect to Claude Models on Google Cloud (Anthropic managed)?**

Java uses a backend object plugged into the `AnthropicOkHttpClient` builder. You need two dependencies, `com.anthropic:anthropic-java` and `com.anthropic:anthropic-java-google-cloud`, both at the same latest version. The backend class, `GoogleCloudBackend`, comes from the package `com.anthropic.googlecloud.backends`:

```java
import com.anthropic.googlecloud.backends.GoogleCloudBackend;

var client = AnthropicOkHttpClient.builder()
    .backend(GoogleCloudBackend.fromEnv())
    .build();
```

`GoogleCloudBackend.fromEnv()` creates the backend from the environment, and `.backend(...)` makes the client target the Anthropic-operated Claude API reached through your Google Cloud project. Java support for this platform is in beta. When you upgrade, change both artifacts together so that their version numbers stay identical.